**I've been asked to lead an AI training session for the teachers at my school. Does Anthropic have anything ready-made, or do I build it from scratch?**

Anthropic has materials you can use as they are. The Claude Academy course "AI Fluency for pK-12: Train the Trainer" includes a Train the Trainer kit that puts everything a facilitator needs for an AI Fluency session with pK-12 educators in one place. You get slides to present, guidance for running each slide, and a workbook for the teachers who attend. Claude Academy estimates about 10 minutes to review the kit, so you can look it over during a short break and see whether it suits your school.